**Who do I talk to about running Claude Managed Agents on our own infrastructure?** *I assumed I'd find a self-serve signup form and haven't.*

Go through your Anthropic account team. They are the route for requesting access to self-hosted Claude Managed Agents, the version in which you operate the server yourself. Before you write to them, check whether a colleague has already done so. Access can belong to a Claude Console organization, and if you're a member of one that has it, you can sign in at https://platform.claude.com and switch to that organization. If none of your organizations has access, the account team is where the request starts.